"Claude Cowork in an Hour: Where do I start?", an on-demand Anthropic webinar, covers both which tasks to delegate and how to ask for them. It presents a few tasks worth handing off to Claude Cowork, together with the pattern that makes a task a good fit, so viewers can spot the next ones on their own. It also shows what a good ask looks like by contrasting a prompt that produces something usable with one that hands the work right back to the user.